**Lumen: a local semantic code search plugin for Claude**

Lumen is a plugin in the Claude plugin marketplace, made by Ory Corp. Its listing describes it as "Precise local semantic code search via MCP." Semantic search finds material by meaning, so results don't depend on matching the exact words of a query. MCP, the Model Context Protocol, is a standard through which a program called an MCP server offers tools to a model such as Claude.

The listing names three stages in how Lumen works.

The first stage is indexing. Lumen indexes a codebase with Go AST parsing. AST stands for abstract syntax tree, a representation of source code as a tree of its structural parts.

The second stage is embedding. An embedding is a list of numbers, or vector, that represents the meaning of a piece of text or code. Lumen creates its embeddings with either Ollama or LM Studio.

The third stage is retrieval. Vector search compares embeddings to find the items closest in meaning to a query, and Lumen exposes this kind of search to Claude through an MCP server.

The word "local" in the description is reinforced by the closing phrase of the listing, "no cloud, no npm." By that account, Ory Corp's plugin does its code search locally, without a cloud service and without npm, the package manager associated with JavaScript.